Reading comprehension, vocabulary and writing are often woven together in a single English language arts lesson, and below-level students are meant to keep all of the strands that the lesson contains. Claude is therefore told to add scaffolds to a strand rather than remove it, so that each proficiency tier still addresses the original standard and retains every learning component. Anthropic's `k12-lesson-differentiation` skill sets this out as rule R2, on standard and strand scope preservation, in `references/ela.md`.